A ski-rental shop's booking assistant used to reach its inventory server through a hand-written relay. The developer has replaced the relay by letting the Claude API call the server directly, and the draft README now claims that tool output "just passes through and isn't stored."

That line is wrong. The feature in use is the MCP connector, a beta capability of the Messages API that connects to remote Model Context Protocol (MCP) servers listed in `mcp_servers`, with no separate MCP client. It is not covered by zero data retention (ZDR) arrangements. Data exchanged with MCP servers is retained according to Anthropic's standard data retention policy.

The retained data includes both the tool definitions that describe what the inventory server can do and the execution results of each call, such as a list of available boot sizes. The README should say that standard retention applies to this traffic.